**Q: Surely the non-EFS workspace accepts anything we send it? My understanding was that approvals only gate the Enterprise Frontier Safeguards path.**

That understanding is wrong, and it can surprise you after a cutover. On Claude Platform, the workspace without Enterprise Frontier Safeguards (EFS) can also refuse a customer's requests once that customer's approval ends. Leaving EFS doesn't guarantee that their traffic is accepted elsewhere.

For that reason, the procedure for moving a customer's traffic opens with a refusal check: look at how to serve customers without EFS before you change any routing. After that, ask the customer if they hold their own bucket, and only then send their requests through the workspace without EFS, still including their user profile ID.